Teacher vocabulary printed on a worksheet comes across as a label about the student instead of something written for the student. On that reasoning, one of Anthropic's K-12 skills swaps words like "scaffold", "tier", "misconception", "differentiation", "anchor task", "formative check" and "sensemaking check" for plain phrases: "If you finish early", "Try this together", "Check your thinking". The abbreviation "CER" is expanded to Claim / Evidence / Reasoning, so "Write a CER" becomes "Explain your claim with evidence and reasoning". This student-facing language rule is in `k12-lesson-differentiation`, part of the k12-teacher-skills repository.